A second-year PhD student in neurobiology has worked through every earlier step of choosing a thesis question. She has notes on ideas, risks, impact and fallback plans, but they sit in separate files and she cannot see how they add up to one project. Skill 8, "Integration and Synthesis", addresses this. It is the final individual skill within the scientific-problem-selection skill of the Bio-Research plugin, published in the GitHub repository anthropics/knowledge-work-plugins. Skill 8 draws all the previous skills together into two things: a coherent project plan and a communication strategy. The student gathers her earlier outputs, shapes them into a narrative, prepares ways to present it and writes an integrated plan. The result is a complete package meant to show that she chose her problem thoughtfully and planned it rigorously.